Lena maintains a Go service with an edit screen for secrets kept in a vault. The screen loads the current entry, and a save button writes the change. From habit she expected the save to be a PUT or PATCH, and she set up her test server's routes that way.

The Anthropic Go SDK uses POST for the write. In the beta service for vault credentials, `client.Beta.Vaults.Credentials.Get` calls GET and `client.Beta.Vaults.Credentials.Update` calls POST, both on `/v1/vaults/{vault_id}/credentials/{credential_id}`.

```go
// getParams is an anthropic.BetaVaultCredentialGetParams
current, err := client.Beta.Vaults.Credentials.Get(ctx, credentialID, getParams)

// updateParams is an anthropic.BetaVaultCredentialUpdateParams
updated, err := client.Beta.Vaults.Credentials.Update(ctx, credentialID, updateParams)
```

Since `current` and `updated` are both `*anthropic.BetaManagedAgentsCredential`, one rendering function serves the screen before and after a save. Her test server needs a POST route on that path.